Dmitri, a platform engineer, has pointed Claude Code at a specific Opus model ID. He knows which features that model supports and wants to state them in the configuration, but he can't find where they go.

Claude Code takes this information from four environment variables, one per pinned model family: `ANTHROPIC_DEFAULT_FABLE_MODEL_SUPPORTED_CAPABILITIES`, `ANTHROPIC_DEFAULT_OPUS_MODEL_SUPPORTED_CAPABILITIES`, `ANTHROPIC_DEFAULT_SONNET_MODEL_SUPPORTED_CAPABILITIES` and `ANTHROPIC_DEFAULT_HAIKU_MODEL_SUPPORTED_CAPABILITIES`. Each holds a comma-separated list of the capabilities that the pinned model supports, for example `effort,thinking`. A pinned model is one whose ID is set for an alias, as `ANTHROPIC_DEFAULT_OPUS_MODEL` does for `opus`. Dmitri works in Windows PowerShell, so he sets both values before starting Claude Code:

```powershell
$env:ANTHROPIC_DEFAULT_OPUS_MODEL = "<opus-model-id>"
$env:ANTHROPIC_DEFAULT_OPUS_MODEL_SUPPORTED_CAPABILITIES = "effort,thinking"
claude
```

Set this way, the values last for that terminal session.